A drone surveying firm is writing a go/no-go rule for certificate changes on Claude's link to its flight log server, and the developer has to define what counts as "go". The link is an MCP tunnel in Claude Enterprise that uses the firm's own certificates.

A server certificate passes its pre-deployment check only when OpenSSL 3 gives all three results:

* **Trust:** `openssl verify` prints `tls.crt: OK`.
* **Hostnames:** the `subjectAltName` output shows each route's hostname, or the wildcard for the tunnel domain, as a `DNS:` entry.
* **Key:** the public key comparison prints `key matches` with no passphrase prompt.

Any missing result is a no-go. Compare both certificates, `ca.crt` and `tls.crt`, with the certificate requirements, and issue a server certificate that passes. The strict rule matters because the tunnel stack looks healthy with an untrusted certificate while each request fails.